**Decision guide: does this agent need Programmatic Tool Calling?**

With Programmatic Tool Calling (PTC) on the Claude API, Claude invokes tools from code that it writes and runs in the code execution environment, instead of making a round trip through the model for every invocation. The questions below help judge whether an agent will benefit.

**1. Can the tools be run repeatedly by code, with no human oversight?**
PTC suits tools that are safe for programmatic, repeated execution while nobody is supervising the calls. A tool that needs a person watching each invocation does not meet this condition.

**2. Are the tool results large and heavy with metadata?**
Datasets that must be filtered, parsed or aggregated are where PTC helps most. An expense record carrying receipt URLs, approval chains and merchant details is a typical case. The same reasoning covers any raw tool output that would otherwise pollute the model's context.

**3. Does one call need the result of an earlier call?**
Sequential dependencies point toward PTC. For instance, an agent may look up a custom budget only for employees whose spending has already been found to exceed the standard limit.

**4. Is the same operation repeated over similar entities?**
When several tool calls run in sequence, or in a loop across comparable items, PTC fits well. Checking expenses and budgets for every member of a team has this shape.

**5. Could computation shrink what the model has to read?**
If code can reduce hundreds of records to a few totals before anything reaches the context window, PTC gives that code a place to run.

A workflow that passes the first question and matches any of the other four has the traits under which PTC is most beneficial.